When one agent messages another in a Claude Managed Agents session on Amazon Bedrock (beta), both ends get a record. The sender's output stream shows an observability event, `BetaManagedAgentsAgentThreadMessageSentEvent`, and the target thread's input stream receives the delivery as `BetaManagedAgentsAgentThreadMessageReceivedEvent`. New child threads are made visible to session observers through the parent thread's output stream, where `BetaManagedAgentsSessionThreadCreatedEvent` is written.